Cache diagnostics is offered through the Messages API on two platforms: the Claude API and Claude Models on Google Cloud (Anthropic managed). On both, all models support it, so a request can carry the `diagnostics` object and learn where its prompt diverged from the previous request regardless of the model chosen. Managed Agents is the exception on Claude Platform, since cache diagnostics is not available there.